A grant-proposal assistant needs a best case and a worst case for its pricing sheet. The scenario: a user submits a long draft to Claude Opus 5.5 on the Claude API, the request is declined before any text appears, and Claude Opus 4.8 answers it instead.

Anthropic's worked example supplies both bounds in USD for 20,000 uncached input tokens and a 1,000-token answer, assuming the same input count on both models.

| | Refusal not billed | Refusal billed |
| --- | --- | --- |
| Refusal on Claude Opus 5.5 ($4 per million input tokens) | $0 | $0.08 |
| Retry on Claude Opus 4.8 | $0.125 | $0.125 |
| Total | $0.125 | $0.205 |

The gap is the $0.08 refusal charge. For a before-output refusal like this one, the category in `stop_details.category` decides which column applies.